**Q: Our dev servers sit behind a bastion host. I assumed Claude Desktop can only SSH straight to a machine. Is that right?**

No, a bastion works. Configure a `ProxyJump` or a `ProxyCommand` in the target host's entry in `~/.ssh/config`, and Claude Desktop applies it when it opens the SSH remote session. Which one to pick depends on the client that makes the connection. `ProxyJump` functions only with the device's OpenSSH client, while `ProxyCommand` is honored by both the OpenSSH client and the app's built-in SSH client. On macOS and Linux the OpenSSH client is the default, and on Windows the default depends on the host. For devices that use the built-in client, for example because `sshTransport` is `builtin`, write the route as a `ProxyCommand`.